**Q: My MCP server is remote, and I'd love for people to fill in a little form or click "confirm" right in the conversation. I believe the UI skill in Anthropic's `mcp-server-dev` plugin can handle remote servers too. Have I got that right?**

You have. The skill is called `build-mcp-app`, and it works on remote servers as well as on MCPB bundles, which are local stdio servers packaged with their runtime. Its purpose within the `mcp-server-dev` plugin is to add interactive UI widgets that are rendered inline in chat. Forms, pickers and confirm dialogs are the kinds of widget it names, so both your form and your confirmation step fall within its scope.